**Decision guide: does the portfolio-monitoring skill fit the request?**

The questions below help match a task to the portfolio-monitoring skill in Anthropic's anthropics/financial-services repository.

**Is the task one the skill was written for?** It is meant for reviewing portfolio company financials, preparing board materials or monitoring covenant compliance. Requests worded as "portfolio update", "covenant check", "monthly financials", "review portfolio company" or "how is [company] performing" are its listed triggers.

**Is the data in an accepted format?** The skill takes a financial package as an Excel workbook, PDF or CSV. It has Claude extract six items: revenue, EBITDA (earnings before interest, taxes, depreciation and amortization), cash balance, debt outstanding, capex and working capital. Claude then identifies the reporting period and compares it with the prior period and the budget or plan.

**Is there a budget?** If none is provided, Claude's instruction is to ask for one.

**Are covenants the concern?** Covenants are conditions set in a credit agreement. When their levels are unknown, the skill has Claude ask the user for the agreement's terms. Among the measures it tracks is the leverage ratio, which it defines as Net Debt / LTM EBITDA, with LTM standing for last twelve months.

**How many periods are available?** Trend analysis applies only if multiple periods are provided. In that case the skill directs Claude to chart key metrics (revenue, EBITDA, cash) over time, classify each trend as accelerating, decelerating or stable, and compare the results against the underwriting case.